A cloud administrator at a retail chain reaches Claude through the company's Amazon setup. A colleague sent him a lookup command built around an Anthropic API key, but what he holds is an AWS access key, a secret key and a session token.

On Claude Platform on AWS, the beta Get Workspace endpoint has a regional host, and the request is signed with AWS SigV4:

```bash
curl https://aws-external-anthropic.$AWS_REGION.api.aws/v1/organizations/workspaces/$WORKSPACE_ID \
    -H 'anthropic-version: 2026-10-21' \
    --aws-sigv4 "aws:amz:$AWS_REGION:aws-external-anthropic" \
    --user "$AWS_ACCESS_KEY_ID:$AWS_SECRET_ACCESS_KEY" \
    -H "x-amz-security-token: $AWS_SESSION_TOKEN" \
    -H "anthropic-workspace-id: $ANTHROPIC_AWS_WORKSPACE_ID"
```

The region appears both in the host and in the `--aws-sigv4` string. His access key ID and secret go in `--user`, joined by a colon, and the session token goes in `x-amz-security-token`. `WORKSPACE_ID` in the path names the Workspace to retrieve, while the `anthropic-workspace-id` header is filled from a separate variable, `ANTHROPIC_AWS_WORKSPACE_ID`.